Early access on Claude Platform covers both experimental features and new model capabilities, ahead of the point where they enter the standard API. The built-in tools of Claude Managed Agents are an example: they are in beta on every model, and using them requires the value `managed-agents-2026-04-01`. Values of this kind, which unlock what the standard API does not yet include, are called beta headers.